**Q: Downloading through the Claude Files API: do I pass the filename as a query string, or what?**

No, you identify the file by its ID, and the ID goes in the URL path. The Download File endpoint in the Claude API's beta Files API is `GET /v1/files/{file_id}/content`, and it has a single path parameter, `file_id`. That parameter is a string holding the ID of the File you want. It sits between `/v1/files/` and `/content`:

```bash
curl https://api.anthropic.com/v1/files/$FILE_ID/content \
    -H 'anthropic-version: 2026-10-21' \
    -H "Authorization: Bearer $ANTHROPIC_API_KEY"
```

In this command the shell variable `$FILE_ID` supplies the value of `file_id`.